"Shorter, please, no recap." Lucía, a site reliability engineer, types some version of that line into Claude Code a dozen times a day.

An output style fits her case. It is a set of instructions that applies to every response in a session, so it suits a consistent voice, length, or format, or a different role for Claude. Switching takes one command, available in Claude Code v2.1.269 or later:

```text
/output-style concise
```

The built-in Concise style leads with the result and leaves out preamble, narration, and recaps. It takes effect from her next message, as mid-session switches do from v2.1.251 on.

A style remains an instruction that Claude follows, and nothing enforces it. If Lucía wants guidance for only one kind of task, a skill fits better. If something must happen without fail, such as blocking a command, she needs a hook, which Claude Code runs itself.